**How Claude Code JSON settings combine across policies**

When a group's policy in the Enterprise Admin Console sets the same Claude Code JSON setting as the organization, the outcome depends on the kind of value. Single values aren't combined, and the highest-ranked policy that defines one supplies it. That ranking also picks the MCP allowlist, `allowedMcpServers`, as a complete unit. Other lists accumulate, which means a deny rule written for the whole organization survives whatever the group's policy contains. An example of an accumulating list is `permissions.deny`.